A data engineer builds a status dashboard in Claude Code and assumes his teammate can already see it, since they work at the same company. She looks for it and finds nothing.

The dashboard is a Claude artifact, and artifacts start private to the person who made them. Nothing is shared until the creator shares it. This holds on every plan (Free, Pro, Max, Ultra, Team and Enterprise) and wherever the artifact was made: in a chat, from a template, or in Claude Code.

To let her in, he opens the artifact in Claude on the web or Claude Desktop, clicks "Share," chooses who can open it, and sends her the link. One kind of item is excluded: home screen widgets, which are in beta, can't be shared.